**Questions and answers about classic projects in Claude Cowork**

Classic projects are Claude Cowork workspaces that keep related tasks together with their files, context, instructions, and memory.

**Which plans and devices have Cowork?**
All paid plans (Pro, Max, Ultra, Team, and Enterprise) include Cowork on desktop. For web and mobile, it's available on Pro, Max, Ultra, and Team plans, where the Team version is in beta. Enterprise plans get it on web and mobile when an owner enables it.

**Will Claude use what it learned in one project in a different project?**
No. Claude can remember context from tasks you've run in a project and apply it to future tasks in that same project, but this doesn't carry over to other projects.

**Is a project's memory separate from my other chats?**
Not while "Use account memory" is on. A project shares memory with your chats outside of projects. To separate it fully, open the project's page and turn off "Use account memory" under Memory.

**Can a colleague work in my project?**
On Team and Enterprise plans, you can share a Cowork project just as you would a project in Claude, giving people in your organization "Can view" or "Can edit" access. You can change or remove the access afterward. Enterprise plans also have group sharing, in beta. Projects on the new version of projects (beta) can't be shared.

**Does archiving a project delete my files?**
It doesn't. Files and folders on your computer that relate to the project are unaffected. The project's metadata disappears from the UI but is not removed locally.